A help desk engineer named Tomás is building an onboarding script. It should show which sorting rules a new hire's mailbox already has and then add one more.

Both steps use one path in the Zoom Mail API, and the HTTP method decides what happens. Zoom calls these rules email filters.

```
GET  /emails/mailboxes/{email}/settings/filters   # list_email_filters
POST /emails/mailboxes/{email}/settings/filters   # create_email_filter
```

`GET` lists the email filters, under the operation ID `list_email_filters`. `POST` to the same path creates an email filter, under the operation ID `create_email_filter`. Tomás fills in `{email}` for the new hire's mailbox and puts the base URL `https://api.zoom.us/v2` in front. The Zoom plugin's Mail reference in anthropics/knowledge-work-plugins advises checking the API Hub operation page for exact scopes before implementation, so he looks up each operation there.